**Getting transcripts of sessions on users' machines**

When a Claude Code or Cowork session runs on a user's own machine, its transcript comes from `GET /v1/compliance/apps/sessions/local/{session_id}/messages`. Metadata for that single session is at `GET /v1/compliance/apps/sessions/local/{session_id}`, and an organization-wide list of such sessions is at `GET /v1/compliance/apps/sessions/local`. Together these are the Compliance API's local session endpoints. Claude Enterprise organizations first received them as a beta on August 11, 2026, and the beta ended for Cowork and Claude Code sessions on August 26, 2026.